**Q: Claude on Amazon Bedrock, Python. Where does the system prompt go?**

Pass it to the `converse` function through the top-level `system` parameter, next to `modelId` and `messages`. The system prompt is the text that tells Claude what role to adopt.

```python
system_prompt = """
You are an AWS cloud support specialist. Your job is to answer user queries related 
to cloud hosting services on AWS.
"""

response = client.converse(
    modelId=model_id, 
    messages=messages, 
    system=[{"text": system_prompt}]
)
```

Here `client` is your Amazon Bedrock client, `model_id` identifies the Claude model and `messages` holds the conversation. The prompt is wrapped in a list containing a dictionary with a `"text"` key, and it must contain at least one character.